The clinical trial protocol template bundled with Anthropic's clinical-trial-protocol skill (`FDA-Clinical-Protocol-Template.md`, in the anthropics/healthcare repository) gives a specific retention period for National Institutes of Health (NIH) grantees. According to its "Study Records Retention" instructions, grantees must retain records for three years, counted from the date of Federal Financial Report (FFR) submission. The same instructions tell the investigator to follow the retention rule with the longest period.